**Our reviewer clicks "approve all" when the agent has queued up several tool calls. I figured one confirmation releases the whole batch in Managed Agents?**

It doesn't. Claude Managed Agents expects a separate `user.tool_confirmation` for every tool-use event that has `evaluated_permission === 'ask'`, the marker for a call waiting on your decision. Each confirmation identifies its call through `tool_use_id`, set to that event's `id`. If your TypeScript client has collected those events in an array called `pending`, "approve all" becomes a loop:

```ts
for (const event of pending) {
  await client.beta.sessions.events.send(session.id, {
    events: [{ type: 'user.tool_confirmation', tool_use_id: event.id, result: 'allow' }],
  })
}
```

Since each call gets its own answer, the reviewer can also allow some and deny others.